# Comparing the Two PDF Skills in DevExpress Office & PDF File API

The DevExpress Office & PDF File API plugin, listed in the Claude marketplace, handles PDF through two separate skills. Its listing counts both "legacy PDF" and "new PDF (CTP)" among the areas covered, next to Spreadsheet, Word Processing, Presentation, Barcode, Unit Conversion, Excel Export, Zip and AI-Powered Extensions.

| | First PDF skill | Second PDF skill |
|---|---|---|
| Identifier | `devexpress-office-file-api-pdf` | `devexpress-office-file-api-pdf-new` |
| API | DevExpress PDF Document API | The new `DevExpress.Docs.Pdf` API |
| Operations named | Creating, reading, editing, merging, signing, extracting content | Creating, loading, modifying, securing, printing |
| Platform | .NET | .NET |

**Where the descriptions overlap.** Both skills create PDF documents, and both work on existing files. The description of `devexpress-office-file-api-pdf` speaks of reading and editing, while that of `devexpress-office-file-api-pdf-new` speaks of loading and modifying.

**Where they differ.** Merging, signing and content extraction are named for the DevExpress PDF Document API, which performs them on PDF files programmatically. Securing and printing are named for `DevExpress.Docs.Pdf`.

**How the newer API is characterized.** The listing calls `DevExpress.Docs.Pdf` "a modern object-oriented DOM approach for .NET". DOM stands for document object model, a design in which code works with a document as a structure of objects.

The suffix is the quickest way to tell the identifiers apart: the one ending in `-pdf-new` targets `DevExpress.Docs.Pdf`, and the one ending in `-pdf` targets the PDF Document API.